Looking over a newly created load balancer, Mei notices that its security group admits `0.0.0.0/0` and that its listener accepts TLS 1.0. Both are defaults. The load balancer fronts Claude apps gateway on Amazon EKS and came from an Ingress managed by the AWS Load Balancer Controller. Two Ingress annotations replace the defaults:

```yaml
alb.ingress.kubernetes.io/inbound-cidrs: <your-corporate-cidr>
alb.ingress.kubernetes.io/ssl-policy: ELBSecurityPolicy-TLS13-1-2-2021-06
```

The first makes the controller-managed frontend security group admit only the corporate network in place of `0.0.0.0/0`. The second stops the listener from falling back to the legacy default policy, which accepts TLS 1.0 and 1.1. Mei substitutes her company's address range for the placeholder. Both annotations come from the gateway's AWS example, which is a working example and isn't a supported production deployment.